**Q: I remember a draft of the stateless MCP proposal with `sessions/create` and `sessions/delete`. Is that how I'm supposed to manage sessions now?**

No. SEP-2575, "Make MCP Stateless" (a Model Context Protocol proposal created 2025-06-18, status Final), originally included those two RPCs to manage the lifecycle of a logical session, but it ended up leaving session management to a separate proposal, SEP-2567. That proposal goes further: it proposes removing sessions entirely and replacing them with explicit state handles. This direction follows the sessions-vs-sessionless decision made by the MCP Core Maintainers. SEP-2575 is kept as a historical record of the accepted design, so the current MCP specification and its changelog hold the authoritative requirements.